Results for a slow tool call on the Claude Messages API can be sorted by when they're sent. With async tools, available on select models including Claude Sonnet 5.5, the result placed in the `user` message immediately following the call is called its first result, and anything sent afterward for the same call is called a late result. An application may send one of those later `tool_result` blocks with `status: "running"`, keeping the call open; such a block is known as a progress update.